A client consuming a streamed Claude API response receives text in pieces, called text deltas, and has to know which content block each piece belongs to before it can update the right part of the response. The value that answers this is the `index` field, which points to the specific block that a delta modifies. The Claude documentation behind the July 2, 2024 Claude Cookbook guide on retrieval augmented generation (RAG) explained the field in these terms.